After taking over a nonprofit's website duties, Hana inherits several apps hosted on Nimbus Land. She does not yet know what exists, how the latest builds went, or which settings and databases are in place, and she wants Claude to help her take inventory.

The Nimbus Land plugin for Claude, listed in the Claude marketplace, has tools for that inspection:

```
list_apps        get_app
get_app_health   get_app_logs
list_builds      get_build
get_build_logs   get_env
list_databases
```

They cover apps, builds, configuration and databases. The plugin's listing says Claude can check status and read logs and build logs, and that secret values in environment variables stay masked. It also says each call is checked against the access Hana approved and her role in her organization.